Changing only the service name is not enough when Go code that creates a Claude Message Batch (asynchronous Messages API requests) moves to `client.Beta.Messages.Batches`. Every layer of the creation payload gets a new type as well. The outer `MessageBatchNewParams` turns into `BetaMessageBatchNewParams`, each `MessageBatchNewParamsRequest` entry into `BetaMessageBatchNewParamsRequest`, and the `MessageBatchNewParamsRequestParams` within an entry into `BetaMessageBatchNewParamsRequestParams`.

```go
anthropic.BetaMessageBatchNewParams{
    Requests: []anthropic.BetaMessageBatchNewParamsRequest{
        {
            CustomID: "request-1",
            Params:   anthropic.BetaMessageBatchNewParamsRequestParams{ /* ... */ },
        },
    },
}
```